`smart_reports_attribution_enabled` is one of the settings that Anthropic's Compliance API can return from `GET /v1/compliance/organizations/{organization_id}/settings`, the endpoint for an organization's effective settings. It can be omitted when the API key making the request was not created in the requested organization. A response that lacks the setting therefore does not mean that the setting is off.